# What to raise with the Anthropic account representative when moving off Bedrock

Consider a team that wants Claude to produce its monthly slide decks and spreadsheets. It uses Amazon Bedrock today and is drawn to Claude Platform on AWS, the offering that Anthropic operates and AWS bills. The move brings Agent Skills for generating PowerPoint, Excel, Word and PDF files, code execution in Anthropic's managed sandbox, and a wider set of Claude API beta features through the `anthropic-beta` header, within the platform's feature limitations.

Two migration matters go through the Anthropic account representative.

**Commercial terms.** The invoice keeps coming from AWS and AWS commitment retirement stays in place, although charges now flow through AWS Marketplace rather than as a native AWS service. A negotiated discount or an AWS Marketplace private offer does not follow the workload automatically. The team asks the representative to set up terms for Claude Platform on AWS.

**Zero Data Retention (ZDR).** Anthropic's ZDR program does not apply on Bedrock, so there is no arrangement to carry across. On Claude Platform on AWS it is opt-in and available on request, under the same policy as the first-party Claude API. If any production workload depends on data-retention guarantees, the team confirms before migrating it that ZDR is enabled for the organization and that it applies to the models in use. The second check matters because Covered Models, including Claude Opus 5.6, require 30-day retention unless the organization qualifies to use them under ZDR. The representative can say whether it qualifies.